**Q: New to this. What happens if I leave Issuer URL blank when adding an authorization server in Claude Tag? I assumed it was required.**

The field is optional. In the **Connect an authorization server** dialog on Claude Tag's **Federated agent access** page, an empty **Issuer URL** makes the token endpoint itself the token's audience, meaning the address the token names as its recipient. If your token endpoint is `https://auth.example.com/oauth2/token` and you leave the field blank, that endpoint URL is the audience.

When you do fill it in, enter the issuer identifier your authorization server uses, for example `https://auth.example.com`. It has to be an HTTPS URL on the token endpoint's host, or the dialog rejects it.